An implementer who needs binding requirements for serving skills over the Model Context Protocol (MCP) should rely on the current MCP specification and its changelog rather than on the proposal that set out the accepted design. That proposal reached Final status and is preserved to show what was accepted, and it does not track later changes to the protocol. Written on behalf of the Skills Over MCP Working Group and created on 2026-04-23, this Extensions Track proposal is SEP-2640, "Skills Extension".